A job that needs very long generated text, up to 300k tokens, can run as a batch on a supported model. The supported Claude models are Haiku 5.5, Sonnet 4.6, Sonnet 5, Sonnet 5.5, Opus 4.6, Opus 4.7, Opus 4.8, Opus 5 and Opus 5.5; Claude Opus 4.5 is absent from that group. The higher limit is a beta capability of the Message Batches API, turned on by the `output-300k-2026-03-24` header.